**Q: I've been thinking of prompt injection as the agent version of insider risk. Does Anthropic see it that way, and what other risks does it flag?**

It does. Anthropic's enterprise guide to securing coding agents (November 23, 2026) pairs insider risk with prompt injection. Organizations handle insider risk today with social engineering awareness training, verification, and reporting paths; with an agent, the check moves to the tool call and the network boundary.

The guide names four agentic risks in all: leaked credentials and privilege abuse, unvetted dependencies and extensions, data exfiltration, and prompt injection. It notes that security leaders already know risks like leaked credentials, abused privileges, compromised dependencies, and insider threats, but that attack surfaces, velocity, and scale all change with agents.